The operations manager of a publishing house is introducing Claude Desktop in stages. She does not want the Cowork tab available until the training sessions are finished, and asking editors to ignore it has not worked. Her administrator can control the tab with a managed setting.

`coworkTabEnabled` is a boolean key that allows the Cowork tab. Claude Desktop v1.9659.0, released on 2026-05-27, added it. An MDM deployment, which delivers settings through a plist or the registry, uses that key name. A local file or bootstrap remote configuration uses the JSON form `coworkSurface.enabled`. During the first stage the administrator writes:

```json
{
  "coworkSurface": {
    "enabled": false
  }
}
```

After training, changing the value to `true` allows the tab. The editors' computers need v1.9659.0 or later, since the key first shipped there.